At the end of each season, a youth soccer league's app turns coaches' match notes into written player summaries. A loop fires one request after another at Claude Opus 4.6, and the volunteer developer pays full price for work that nobody is watching in real time.

The Batch API suits this job, since batch requests are discounted by 50% on input and on output. The base prices of Claude Opus 4.6 are $5 per million tokens (MTok) of input and $25 / MTok of output, which makes the batch rates $2.50 and $12.50.

Suppose a season's run reads 8 million tokens and writes 2 million. At base prices that is $40 plus $50, or $90. Submitted through the Batch API with the model `claude-opus-4-6`, the same tokens cost $20 plus $25, or $45.